"Scaling AI Agent Development at Netflix: Production Insights with Claude Sonnet 4.5", an on-demand webinar from Netflix and Anthropic, lists four topics. The first is Netflix's AI infrastructure strategy: how the company prioritizes and scales internal AI capabilities across a 3,000+ developer organization. The second is evaluation frameworks, meaning how Netflix measures model performance and developer productivity and drives continuous improvement. The third is the set of Claude Sonnet 4.5 features that Anthropic presents as enabling reliability and performance. The last is the transformation of the developer experience, summarized as "Moving beyond operational assistant bots".